Some short calls from Claude for M365 reach a model endpoint without the add-in's name, the device identifier, a session ID, or an account ID. Chat messages and helper requests from the Office add-in do carry identifiers, with the account ID present only for a Claude account sign-in. The calls that lack them exist to find out which models the endpoint offers and whether it supports features like web search and code execution. They are the add-in's test requests.